Every night, a scheduled Go job at a car-sharing startup prepares a work session for its coding assistant, and the session then sits there with nothing to do. The job still has to say what the task is.

In Claude Managed Agents, an instruction reaches a session as a user message event. The Anthropic Go SDK sends it with `client.Beta.Sessions.Events.Send`, given the context, `session.ID` and params whose `Events` slice holds the message:

```go
_, err = client.Beta.Sessions.Events.Send(ctx, session.ID, anthropic.BetaSessionEventSendParams{
    Events: []anthropic.BetaManagedAgentsEventParamsUnion{{
        OfUserMessage: &anthropic.BetaManagedAgentsUserMessageEventParams{
            Content: []anthropic.BetaManagedAgentsUserMessageEventParamsContentUnion{{
                OfText: &anthropic.BetaManagedAgentsTextBlockParam{
                    Text: "Review the auth module",
                },
            }},
        },
    }},
})
if err != nil {
    panic(err)
}
```

`Send` returns a result and an error, and this job keeps only the error. If it also wants to follow the work, it opens the session's event stream before sending, because the stream delivers only events that occur after it opens.